Cost per completed task is the measure to use when comparing Claude models on the Claude Platform. It counts what a workload spends for each task that actually succeeds. Per-token price misses part of the bill, because failed attempts are billed too. A developer should price every candidate this way on their own traffic, and the candidate list should include a stronger model running at a lower effort level.